Every time Lena, a content editor, starts a thread with Claude in #newsletter, she pastes the same paragraph first: this channel drafts the weekly newsletter, keep the tone warm, use sentence-case headlines, never use exclamation marks. Teammates who skip the paste get off-style drafts.

Claude Tag, Claude in Slack, has a home for that paragraph. The **Channel instructions** field holds standing guidance that Claude reads in every new session in the channel. It suits exactly what Lena pastes: the channel's purpose, its conventions, the tone replies should take, and anything Claude should do or avoid there.

She opens the channel's Configure page from the **Configure** link in a Claude reply's footer, or by sending `@Claude !configure`, writes the guidance in the field, and saves. New sessions in #newsletter then pick it up. Editing requires signing in to her Claude organization on claude.ai, and an admin can restrict it.